# How to show subagent activity with the TypeScript Agent SDK

An interface built on `query()` in the TypeScript Agent SDK can display what subagents are doing at two levels of detail. Both are off by default.

**1. Define the agents.** The `agents` option is a record that maps names to `AgentDefinition` values and defines subagents programmatically. The similarly named `agent` option is a single string that chooses the agent for the main thread, and that name must be defined either in `agents` or in settings.

**2. Turn on short status lines.** With `agentProgressSummaries: true`, one-line progress summaries are generated for subagents and forwarded in the `summary` field of `task_progress` events. Foreground and background subagents are both covered.

**3. Turn on the nested transcript.** With `forwardSubagentText: true`, a subagent's text and thinking blocks arrive as assistant and user messages that have `parent_tool_use_id` set, which lets your interface render them as a nested transcript. If the option stays `false`, Claude Code omits the text and thinking blocks of a subagent running in the foreground.

```typescript
import { query } from "@anthropic-ai/claude-agent-sdk";

for await (const message of query({
  prompt: "Review the project",
  options: {
    agent: "lead", // defined in settings
    agentProgressSummaries: true,
    forwardSubagentText: true,
  },
})) {
  console.log(message);
}
```

A compact status bar needs only the summaries. A view that shows each subagent's words and thinking needs `forwardSubagentText`.